How much must a developer spell out when offering a tool to Claude? For web search, very little: Anthropic provides and runs it, so a versioned identifier and a name suffice, as in `{"type": "web_search_20260209", "name": "web_search"}`. For a function of the developer's own, Claude has to be told what it is called, what it does and which arguments it takes, which are the `name`, `description` and `input_schema` fields. Either kind of declaration goes into the `tools` list of the Claude API request.